`opaque_tunnel`, `plaintext_header_set` and `bodyless_method_body` are three refusal codes that srt-proxy, Anthropic's Sandbox Runtime proxy, sends in `X-Deny-Reason` with status 403. The first is for a CONNECT that would not be TLS-terminated. The second is for a plain-HTTP request that the decider, the separate process ruling on requests, allowed with header sets while `--plaintext-header-set` is off. The third is for a `GET`, `HEAD` or `OPTIONS` request that has a body the decider asked for.